Cloud recording status in the Zoom Video SDK for Windows is delivered along with a consent handler, `IZoomVideoSDKRecordingConsentHandler* pHandler`, by the callback `onCloudRecordingStatus`. A user's recording consent has a separate callback, `onUserRecordingConsent`, whose one parameter is that user. The host's request to unmute arrives without arguments as `onHostAskUnmute()`. The partner-built Zoom plugin in Anthropic's knowledge-work-plugins repository files all three under recording callbacks in its listing of the C++ interface `IZoomVideoSDKDelegate`.

```cpp
// Recording callbacks
virtual void onCloudRecordingStatus(RecordingStatus status,
                                   IZoomVideoSDKRecordingConsentHandler* pHandler) = 0;
virtual void onUserRecordingConsent(IZoomVideoSDKUser* pUser) = 0;
virtual void onHostAskUnmute() = 0;
```